A developer at a concert lighting rental company needs to get a replacement credential into Kubernetes, and worries about pressing Enter on an empty clipboard.

Her Helm install runs an MCP tunnel in Claude Enterprise, and she stores the connect token herself. After a leak, the new token goes into a new Secret in the `mcp-tunnel` namespace, with a timestamped name and the key `connect-token`:

```bash
(
  printf 'Connect token: '; read -rs TOKEN; echo
  [ -n "$TOKEN" ] && printf %s "$TOKEN" |
    kubectl -n mcp-tunnel create secret generic "tunnel-connect-$(date +%Y%m%d%H%M)" \
      --from-file=connect-token=/dev/stdin
)
```

The `[ -n "$TOKEN" ]` test skips creation when nothing was entered. On success, `kubectl` prints the new Secret's name, which she then sets as `tunnel.connectTokenSecret`. An install with another install name uses that name in place of `mcp-tunnel`.